After a planned freeze at a chain of climbing gyms, a developer has three switched-off credentials to bring back and finds only one of them on the first admin screen.

Each returns the Compliance API's 401 message `API key has been deactivated.`, and on Claude Platform the place to re-enable a disabled key depends on its kind:

- **Compliance Access Key** (`sk-ant-api01-...`): the API settings page in claude.ai, found as **API** under **Organization settings**, at `claude.ai/admin-settings/api-access`.
- **Console Admin API key** (`sk-ant-admin01-...`): the Admin keys page in the Claude Console, at `platform.claude.com/keys/admin-keys`.
- **A key that works across all organizations**, when the parent organization is enrolled in Centralized Management: a parent organization owner re-enables it on the API keys page at `admin.claude.com/api-keys`.

These steps only help keys that were disabled. A deleted key shows the same message, cannot be restored and must be replaced with a new one.